Linking a cloud account in the Verification Portal for Claude Platform depends on being in the right organization and holding a role that can link accounts. Someone signed in to the wrong organization should open the portal in the intended one. Someone lacking the role should hand the job to a colleague who has it. If both conditions are met, clicking **Try again** is the next step. These are the responses to the message “Admin access needed”.